**Allowed websites in a Claude Tag bundle used with the Agent Proxy**

**Allowed websites** entries, together with path prefixes, limit what a custom connector in a Claude Tag bundle covers. For sessions behind Claude Code's self-hosted Agent Proxy (public beta), give the connector only the entries and prefixes it needs, and leave out the Anthropic API's host. Keep each credential short-lived. List specific hosts instead of `*` or a broad wildcard, because the proxy connects to private address ranges.